# Review of a draft lab memo on the Claude Team plan for scientists

A lab manager drafted a memo proposing the Claude Team plan for scientists. Four of its sentences needed correction.

> "Any research lab gets the discount."

This overstates access. The plan gives discounted access to a Claude Team subscription to academic and non-profit research groups and labs that have been verified, and it is offered to a limited number of groups. The memo should add that final pricing is confirmed after verification at sign up and that terms apply.

> "Claude Code and SSO need Premium seats."

They don't. Every seat, Standard or Premium, includes all of Claude Team: Claude Science, Claude Code, Claude Cowork, central billing and administration, and single sign-on (SSO).

> "Each person gets a personal API balance, so six Premium seats give us $600 a month."

Two things are wrong here. Monthly credits for the Claude API do come with Claude Max, Ultra, and Team plans, and on this plan the amounts are $20 USD per Standard seat and $100 USD per Premium seat. The credits are pooled into a single monthly balance for all seats, though, and that balance is capped at $500. Six Premium seats yield $500.

> "Our campus Claude agreement doesn't matter for this."

It matters, and the lab should check with the institution first. When a campus has a Claude agreement, the person to contact is the account administrator. The plan is meant for small research groups at institutions without an enterprise agreement in place. An institution interested in Claude Enterprise can contact Anthropic at claude.com/contact-sales.